The triage rules of the inbox-manager skill, in Anthropic's Small Business plugin, set a target length for "Needs you," the bucket of emails the owner must personally act on. It should be kept to five items where possible. The target is not a hard cap: if eight items qualify, all eight are listed. If twenty qualify, however, the rules say the threshold is wrong and the triage needs tightening, rather than the owner needing a longer list.